An engineering manager remembers that her new robotics group received its Claude Code configuration last week. The report her colleague generated shows a creation date months earlier, and she assumes the report has a bug.

The date is probably accurate. The report reads `created_at` from the `BetaClaudeCodeRBACGroupManagedSettings` object returned by Get RBAC Group Claude Code Managed Settings (`GET /v1/organizations/claude_code/managed_settings/rbac_groups/{rbac_group_id}`). That field is an RFC 3339 timestamp, such as `2019-12-27T18:11:19.117Z`, for when the settings document the group uses was first stored. It describes the document, so it can be earlier than the moment the RBAC Group got its settings. It also changes if the group gets a different document.

The column is better labelled "document first stored" than "assigned on". The endpoint belongs to the Claude Code Managed Settings API, which is in beta and available to Claude Enterprise organizations only.